**I assumed `thinking: {"type": "adaptive"}` works on every Claude model. Does that include Haiku 4.5 and the other 4.5 models?**

No. Claude Haiku 4.5 (`claude-haiku-4-5-20251001`), Claude Opus 4.5 (`claude-opus-4-5-20251101`), and Claude Sonnet 4.5 support only manual extended thinking, the legacy mechanism where you supply a token budget. Thinking is off by default on all three, so the request has to ask for it. A Python example with an illustrative budget:

```python
import anthropic

response = anthropic.Anthropic().messages.create(
    model="claude-haiku-4-5-20251001",
    max_tokens=16000,
    thinking={"type": "enabled", "budget_tokens": 8000},
    messages=[{"role": "user", "content": "Plan a no-downtime move of a 2 TB orders table."}],
)
```

Availability matters too. Claude Opus 4.5 is deprecated on Anthropic-operated platforms, and Claude Sonnet 4.5 is retired everywhere except Amazon Bedrock (`bedrock-runtime`).